**Which tools does the Paycor WISE Assistant plugin expose to Claude? Exact names, please.**

The Claude marketplace listing for Paycor WISE Assistant, the plugin that connects Claude to Paycor's workforce intelligence experience, shows six tools:

- `ask_wise`
- `create_wise_upload_ticket`
- `get_wise_file_status`
- `upload_wise_file`
- `upload_wise_workbook`
- `get_wise_workbook_status`

Every name contains `wise`, matching the assistant's name. Three of them include `upload` (`create_wise_upload_ticket`, `upload_wise_file` and `upload_wise_workbook`), and two end in `status` (`get_wise_file_status` and `get_wise_workbook_status`). The remaining tool is `ask_wise`, which comes first in the list.